doca-bare-metal-deployment belongs to the NVIDIA DOCA plugin in the Claude marketplace. The skill covers running a DOCA-linked binary directly on the hardware, with no container and no kubelet involved. Two setups fall within its scope. In the first, the binary runs on host x86 with a BlueField NIC over PCIe. In the second, it runs bare-metal on BlueField Arm.